Providers and deployers of AI face materially different obligations under most regimes, and merging the two into one list drops obligations and blurs risks together. For a company in both roles, recorded as `AI role: Both` in its profile, each regime therefore gets a table with three columns: Obligation, As provider and As deployer. The `aia-generation` skill in Anthropic's claude-for-legal repository gives this reasoning and makes the table mandatory in Section 6 of the AI impact assessment it produces.